**Q: Claude Commerce Agents comes with MCP connectors for Stripe and Snowflake out of the box, doesn't it?**

It doesn't. The anthropics/commerce-agents repository ships no MCP connectors. Both agents reach a business's systems through the backend interfaces that a deployment implements: `StorefrontBackend` for the shopping agent and `MerchantBackend` for the merchant agent.

Stripe and Snowflake do appear in the README, as integration targets. Where an official connector is the source of record, it is what you integrate with. The README names three groups: analytics warehouses (Snowflake, BigQuery, Databricks, Amplitude), finance (Stripe, Square, PayPal, QuickBooks) and delivery (Slack, Google Drive, Gmail).